A staff engineer in Vancouver keeps an hour free now and then for talks about career paths, and she wants one on stepping away from people management that she can put on her calendar. A webinar listed on Anthropic's claude.com site fits: "Back to Individual Contributor (IC)", scheduled for December 17, 2026, from 5:00 to 6:00 PM PT. An individual contributor is an engineer who has no team of reports, as opposed to a manager. The session belongs to the Guest Lecture Series on Engineering Leadership, and its featured speaker is Ryan Law of Grab. She should note one condition before quoting it to colleagues: the listing states, "The speaker's views are their own and don't represent Anthropic." What she hears would be Law's perspective, not an Anthropic position.